**How to set up the clients and build the baseline index (Python)**

These steps follow the Claude Cookbook's Contextual Retrieval guide of September 2024, which uses the Anthropic Python SDK to call Claude and Voyage AI to produce embeddings (vector representations of text chunks).

**Step 1: create the Anthropic client.** This client is used to generate contextual descriptions of chunks.

```python
import os
import anthropic

client = anthropic.Anthropic(
    # This is the default and can be omitted
    api_key=os.getenv("ANTHROPIC_API_KEY"),
)
```

Writing out `api_key` is optional, since the client takes its key from `ANTHROPIC_API_KEY` by default.

**Step 2: provide a Voyage AI key.** The guide's `VectorDB` class, an in-memory vector store, builds its own embedding client in its constructor. When the caller passes no key, it looks up `VOYAGE_API_KEY`:

```python
def __init__(self, name: str, api_key=None):
    if api_key is None:
        api_key = os.getenv("VOYAGE_API_KEY")
    self.client = voyageai.Client(api_key=api_key)
```

**Step 3: load the chunks and index them.**

```python
import json

with open("data/codebase_chunks.json") as f:
    transformed_dataset = json.load(f)

base_db = VectorDB("base_db")
base_db.load_data(transformed_dataset)
```

In the guide's run, this ended with `Vector database loaded and saved. Total chunks processed: 737`.

**Step 4: rerun without paying again.** The `load_data` method checks two things before embedding anything. If the object already holds embeddings and metadata, it returns at once. If not, it looks for `./data/{name}/vector_db.pkl`, which for this database is `./data/base_db/vector_db.pkl`, and loads it when present. Only when both checks fail does it embed every chunk and save the result, so the embedding cost falls on the first run alone.